**After "is not a valid fallback target": where to look**

The Claude API returns a 400 error saying that an entry "is not a valid fallback target" when a `fallbacks` list names a model outside the requested model's list, the requested model itself, or a model that you can't access. Guessing another name isn't necessary. If the request was for Claude Opus 5 (`claude-opus-5`), call `GET /v1/models/claude-opus-5` with the server-side fallback beta, `server-side-fallback-2026-07-01`. The permitted targets for that model are in the field `allowed_fallback_models`.